A finance operations lead has just been given an AI tool for her group and cannot decide what to build first. Every candidate seems either trivial or too ambitious.

Nick Benyo, a software engineer at Jamf, offered advice for teams starting with Claude Cowork in an interview with Anthropic. Lean into the interactive elements, he said: the task list, the ask-question feature and the MCP integration calls visible on the side. Look for high-value knowledge work that has structure, meaning a checklist to get through, inputs to collect, data to pull in and outputs to produce. For the first skill, or reusable workflow, he advised not overthinking it: "Pick a workflow that’s annoying, structured, and repeatable, and build it." He said Jamf's engineering evaluation took 45 minutes, and once people saw the result they started finding their own use cases without being asked.